**Telling a brief stall from a network problem in Claude Code**

When Claude Code warns on every single attempt that it is receiving no data, investigate your network. A warning that goes away unprompted has a simpler explanation: data started flowing again, or a retried request went through. The warning in both cases is the `Waiting for API response` banner, which also carries the words `check your network`.